**I assume the claude-for-legal contract review scans for keywords like "confidential" to decide that something is an NDA. Is that how it works?**

That is the approach it warns against. The `/commercial-legal:review` skill in Anthropic's Commercial Counsel plugin routes by titles. Before reading the body, Claude is told to extract the main agreement title, such as "Master Services Agreement" or "Non-Disclosure Agreement", along with every exhibit, schedule, addendum and attachment title, such as "Exhibit A — Data Processing Addendum". Those titles are the signal for choosing a review skill. The instructions say not to rely on body keywords alone, and give the reason: "a 40-page MSA with "confidential" throughout is not an NDA." An MSA here is a master services agreement.